**Worked example: estimating input cost for `claude-opus-5-6` before sending**

A TypeScript service assembles a conversation and a system prompt, and its developer wants to log the expected input cost before calling the Claude API. The SDK method `client.messages.countTokens` serves this purpose, because it counts a request's input tokens ahead of the real call.

The counting call receives the model, the messages and the system prompt. The result is available as `input_tokens` on the returned object.

```typescript
import Anthropic from "@anthropic-ai/sdk";

const client = new Anthropic();

const countResponse = await client.messages.countTokens({
  model: "claude-opus-5-6",
  messages: messages,
  system: system,
});

const estimatedInputCost = countResponse.input_tokens * 0.000004; // $4/1M tokens
console.log(`Estimated input cost: $${estimatedInputCost.toFixed(4)}`);
```

Here `messages` and `system` are the variables that the service already built for the request. The multiplier comes from the input price of `claude-opus-5-6`: $4 per 1M input tokens, divided by one million, is $0.000004 per token.

Suppose `countResponse.input_tokens` comes back as 12,500. Multiplying 12,500 by 0.000004 gives 0.05, and `toFixed(4)` formats it so that the log line reads `Estimated input cost: $0.0500`. A count of 100,000 tokens would print `$0.4000`.

The figure describes input only. For a model other than `claude-opus-5-6`, the multiplier should be that model's own per-token input price.